The technical lead of a small podcast studio wants his server to be told when something happens in Zoom, so that it can react in real time. He also wants the server to check incoming messages before acting on them.

Zoom webhooks are one way to receive real-time events, and the Zoom plugin's `build-zoom-rest-api-app` skill in Anthropic's knowledge-work-plugins repository makes setting them up step 6 of its Quick Start Path. The skill names three parts of the job: CRC validation, signature verification and event handling.

All three are shown in `examples/webhook-server.md`, an example server written with Express.js. He can start from that file, then follow the skill's cross-references: `zoom-webhooks` for comprehensive webhook documentation and `zoom-websockets` for WebSocket events. For the studio's recordings, `examples/recording-pipeline.md` shows webhook-triggered downloads.